**`client.beta.memory_stores.memories`: create and list**

`client.beta.memory_stores.memories` is the beta memories resource of the Anthropic Python SDK, nested under memory stores. `create(memory_store_id, **params)` sends POST /v1/memory_stores/{memory_store_id}/memories and returns a `BetaManagedAgentsMemory`. `list(memory_store_id, **params)` sends GET to the same path and returns `SyncPageCursor[BetaManagedAgentsMemoryListItem]`. The listed item type, `BetaManagedAgentsMemoryListItem`, differs from the type that `create` returns. In the code, `client` is an SDK client and `params` holds keyword arguments.

```python
memory = client.beta.memory_stores.memories.create(memory_store_id, **params)
items = client.beta.memory_stores.memories.list(memory_store_id, **params)
```